# Questions and Answers: Reading Results from the Claude Security GitHub Action

**Where does a later step find the outcome of a scan?**
Anthropic's Claude Security GitHub Action records it in `$RUNNER_TEMP/claude-security-verdict`. Each line has the form `key=value`. The `verdict` line says `pass` or `fail`, and the lines `findings`, `critical`, `high`, `medium` and `low` count the findings in that verdict.

**The file says `findings=0`. Was the scan clean?**
That line alone does not show a clean scan.

**The review reported nothing. Is the code free of vulnerabilities?**
Anthropic's wording is: "A clean review is not proof of absence."

**Can the results expose a secret from the scanned code?**
They can. Masking is a model's best effort, so a credential from the code can appear in a review, a job summary, a code scanning upload or a report handed to a second job.

**Someone edited the pull request's title, and the run finished quickly. Is something broken?**
A short run after a title or description edit needs no action if its summary links a review. In that case it repeats that review's verdict.

**Should the warning about restored files be investigated?**
The warning `The session changed files that later steps trust, so they were restored: .git/config` is shown by each scan and calls for no action.